`BetaManagedAgentsMultiagentSubagentsParams` is the multiagent subagents setting in the Claude Managed Agents beta Agents API. It determines whether an agent can spawn session threads. The setting is a union of two objects distinguished by `type`. `BetaManagedAgentsMultiagentSubagentsEnabledParams` has `type: "enabled"` and allows the agent to spawn session threads, while `BetaManagedAgentsMultiagentSubagentsDisabledParams` has `type: "disabled"` and means the agent cannot spawn them.

```json
{ "type": "enabled" }
```